# Timeline: the reserved names `anthropic-skills` and `claude-ai` in Claude Code

Claude Code can load skills from local folders, from plugins and from MCP servers, and it can also sync skills from claude.ai. Two consecutive releases changed how the names `anthropic-skills` and `claude-ai` are treated.

**Version 2.1.282 reserved both names.** Three changes arrived together:

1. Skill folders, command files and workflow commands in either namespace stopped loading. A plugin carrying one of the names still loaded, but when names tied it yielded to the synced skill.
2. The allow rules `Skill(anthropic-skills:*)` and `Skill(claude-ai:*)` came to cover only skills synced from claude.ai. Plugins and other skills that merely used such a name fell outside them.
3. An MCP server configured under either name listed no skills and no prompts. Its tools kept working, and renaming the server in the MCP configuration brought the skills and prompts back.

**Version 2.1.283 released one of the names.** The changelog entry reads: "Reverted the 2.1.282 reservation of the `claude-ai` name: skills, commands, workflows and MCP servers' skills and prompts so named load again, and `Skill(claude-ai:*)` rules are ordinary prefix rules".

That reversal undid all three changes for `claude-ai`. Items in that namespace load, a server called `claude-ai` has its skills and prompts again, and the `Skill(claude-ai:*)` rule is no longer limited to synced skills. The entry names only `claude-ai`; it does not mention `anthropic-skills`.